`parentSettingsBehavior`, set to `"merge"`, keeps a new Claude Code managed settings file from displacing Claude Desktop's policy. It matters on a Claude Desktop on 3P device that is getting its first Claude Code managed settings, for example a file that turns off users' hooks with `allowManagedHooksOnly`:

```json
{
  "parentSettingsBehavior": "merge",
  "allowManagedHooksOnly": true
}
```

If the key is left out of that first file, the managed settings can replace Claude Desktop's policy, and the sandbox is part of what can be replaced.